Listing, getting, creating and updating widgets, including updating them in bulk, is covered by five tools that Claude can use on an AI analytics platform. Their names are `bulk_update_widgets`, `update_widget`, `create_widget`, `get_widget` and `list_widgets`. They are part of the CorralData connector, a Claude marketplace listing that lets Claude build and update CorralData dashboards and data apps in natural language via AskCorral.